A platform engineer is tired of rewriting prompts whenever a model provider ships an update, and asks what other teams looked for to avoid that. Anthropic's case study on Matillion, the maker of the Claude-powered assistant Maia, lists reliability among Matillion's reasons for selecting Claude. In Matillion's experience, stable performance across model versions meant it could upgrade to newer Claude releases without re-engineering its entire prompt architecture. Matillion also cited strong reasoning and tool-calling, meaning the ability to select the right tools and sequence complex operations, which is critical for autonomous data pipeline management. A further reason was consistent behavior: the team found it never had to "fight" the model to achieve desired outcomes. These findings come from Matillion's testing, with no specific versions named.